**Email address text box for Claude Console invitations**

The email text box in the Claude Console invitation flow accepts up to 50 addresses. An organization Admin reaches it by clicking "+ Invite" on the Members page (platform.claude.com/settings/members). Addresses in the box are separated either by commas or by new lines, so one invitation step can cover many people joining the Console organization.